While reviewing a pull request for a concert-ticketing backend, a teammate spots a long secret string pasted into a Rust constant. The author explains that the handler needs it to confirm that notifications about the seating agent are real, and she didn't know where else to put it.

The string is the signing secret for Claude Managed Agents webhooks (beta), the HTTP deliveries that the backend receives. It doesn't need to be in the code. In the Rust SDK, `Client::from_env()` reads the secret from the `ANTHROPIC_WEBHOOK_SIGNING_KEY` environment variable. She sets that variable, under exactly that name, wherever the backend runs, and deletes the constant.

A client built that way checks each delivery without the secret appearing in the call:

```rust
let event = client.beta().webhooks().verify(&body, &headers)?;
```

`verify` checks the signature and timestamp and returns the parsed event. `body` must be the raw request body.